A platform engineer at a consultancy holds one credential that spans several workspaces. His Java service needs to state which workspace a given request belongs to, and his logs should record the workspace ID that comes back with each response. So far he has parsed response headers by hand.

The Anthropic Java SDK has a feature for each direction. For outgoing calls, version 2.61.0 (2026-09-04) added the `workspace_id` request option for multi-workspace credentials, meaning credentials like his that cover more than one workspace. For incoming data, version 2.55.0 (2026-08-18) had already added client helpers for accessing the workspace ID in response headers.

The helpers can replace his header parsing from 2.55.0 onward. To get both pieces, he upgrades to 2.61.0 or later and sets `workspace_id` as a request option.